Keeping hook script paths portable is handled, in the `enterprise-devops` example from the plugin-structure skill in Anthropic's claude-plugins-official repository, by prefixing them with a variable. The scripts are sorted into `security/`, `quality/` and `workflow/` folders inside `hooks/scripts/`, and each command hook in `hooks/hooks.json` reaches its script through `${CLAUDE_PLUGIN_ROOT}`. One command from each folder:

```
bash ${CLAUDE_PLUGIN_ROOT}/hooks/scripts/security/scan-secrets.sh
bash ${CLAUDE_PLUGIN_ROOT}/hooks/scripts/quality/check-config.sh
bash ${CLAUDE_PLUGIN_ROOT}/hooks/scripts/workflow/notify-team.sh
```